**Q: I'm moving to Claude's computer toolset. I still pass `enable_zoom` and `display_number` to it like I did before, don't I?**

No. Those two are single-tool options, and they are not fields of a toolset entry. In the Claude Messages API, a `ComputerToolset20260801` entry carries only `type`, `configs` and `cache_control`. Every member tool in the computer family is enabled by default, zoom included, so zoom needs no option to switch it on. It is controlled through `configs.zoom.enabled` instead. To disable zoom, the entry's `configs` portion looks like this:

```json
{
  "configs": {
    "zoom": { "enabled": false }
  }
}
```

A member disabled via `configs` is removed from the schema of the tool that the model is served.